The Zoom plugin is a partner-built Claude plugin in the anthropics/knowledge-work-plugins GitHub repository. It supports planning, building and debugging Zoom integrations. Among its skills is team-chat, which includes an error-codes reference at `partner-built/zoom-plugin/skills/team-chat/references/error-codes.md`. That reference, titled "Error Codes (Common Patterns)", sorts common failure patterns into three groups: auth errors, webhook errors and message rendering issues.